**File names that block a plugin upload**

`notes&ideas.md` fails because `&` is outside the permitted set of letters, digits, spaces, and `_ . - / ( ) ,`. `../shared/util.md` fails for containing `..`, and any absolute path fails for not being relative. `Setup.md` next to `setup.md` fails as well, as would any pair differing only in Unicode normalization or in trailing dots and spaces. `bin/run` fails because nothing may sit under a top-level `bin/`; move executables elsewhere. All of these come from the file and path rules for uploads in the Claude Enterprise Plugins API.